Scenario B3 in the k12-lesson-differentiation skill (Anthropic's anthropics/k12-teacher-skills repository) applies only to math or science. It covers a teacher who names a curriculum lesson by position or title, for example "IM Grade 6, Unit 2, Lesson 3" (IM is Illustrative Mathematics) or "the OpenSciEd lesson on ecosystem dynamics". In that case Step 1, identifying the lesson, is already complete. Claude is told to proceed directly to Step 2, where the tool `find_curriculum_lessons` retrieves the lesson materials, and not to ask the teacher to upload or link the lesson.